Whenever a contractor leaves a video-game localization studio, somebody works through a paper checklist: remove the person from the Anthropic organization, take them out of workspaces, review API keys. A developer wants this driven by code.

The Admin API, rooted at `https://api.anthropic.com/v1/organizations/*`, is built for administering the organization. Its scope includes:

- members and roles, invites, workspaces and workspace members;
- API keys and service accounts;
- rate limit reports, and usage and cost reports;
- workload identity federation (WIF);
- customer-managed encryption keys (CMEK).

Most endpoints accept an Admin API key (`sk-ant-admin...`); service accounts, federation issuers and federation rules require an `org:admin` OAuth token.

Two things fall outside it. The Admin API does not send messages, so the studio's translation prompts to Claude stay on the Messages API. User profiles for end customers, such as the studio's players, belong to a separate API.